Claude Tag brings Claude into Slack as a teammate, in Anthropic's description of the product. A team decides which Slack channels Claude gets access to, and it connects Claude to the team's tools, data and codebases. Anthropic announced Claude Tag in beta on June 23, 2026, for customers with Team and Enterprise accounts.